**Reading the defect-search results for Claude Fable 5.2, Opus 5.5 and Sonnet 5.5**

Anthropic's internal defect-search benchmark tests work that exceeds one context window. Such work gets split into parts, and each part goes to its own session or its own subagent (a worker agent called by an orchestrator agent). The table collects the measured comparisons.

| Configuration | Compared with | Score | Cost |
| --- | --- | --- | --- |
| Opus 5.5 orchestrator, Sonnet 5.5 subagents | One Opus 5.5 session per part, default effort | About the same | About a third less |
| Fable 5.2 as orchestrator | Opus 5.5 as orchestrator | About the same | 19% more |
| Fable 5.2 alone, `low` to `high` | Opus 5.5 alone at `high` | 1.6 to 5.9 points higher | 1.5 to 2.4 times |
| Fable 5.2 alone, `low` to `high` | With Sonnet 5.5 subagents | 3.2 to 7.5 points higher | 2.2 to 3.4 times |
| Fable 5.2 alone, `low` | Fable 5.1 alone, `low` | 3.6 points higher | 32% less |
| Fable 5.2 alone, `medium` | Fable 5.1 alone, `medium` | 3.8 points higher | 37% less |
| Fable 5.2 alone, `high` | Fable 5.1 alone, `high` | 6.1 points higher | 21% less |

Two readings follow. Seating Claude Fable 5.2 as the orchestrator raised the bill without moving the score, whereas letting it do the work alone raised both. Against Claude Fable 5.1 there was no tradeoff at any of the three effort levels.

Treat the figures as a snapshot. They use list prices from the time of measurement and will drift when models and prices change. Your own escalation rate, transcript length, and how cleanly your tasks split shift them as well, so repeat the comparison on your workload.